**Q: I just set up the Legal Builder Hub plugin from Anthropic's claude-for-legal repo, and I'm not going to remember to check for new community skills. A colleague said something checks once a week in the background. Is that right?**

Yes, your colleague is right. The plugin includes a scheduled agent named registry-sync, and its default cadence is weekly. It monitors the watched registries, which are the GitHub collections of community legal skills that the hub follows, and looks for skills that are new or updated. It then posts notifications according to your update preferences. Slack notifications need a Slack MCP server configured in your environment; without one, registry-sync writes its digest to a file.